A consulting firm's reporting job keeps its own table of staff who asked for a larger Claude budget. One week, a request that the job recorded earlier is missing from a fresh pull, and the developer suspects a paging bug. The consultant who sent it left the company on Friday.

The gap is expected behavior in the Spend Limits API for Claude Enterprise organizations. `GET /v1/organizations/spend_limit_increase_requests` lists spend limit increase requests, which members create by clicking **Request more usage** in claude.ai. That list excludes any request whose requester is no longer a member of the organization.

The job should therefore not read a vanished entry as an approval or a denial, and a report built from the list covers current members only. The endpoint requires an Enterprise Admin API key with the `read:spend_limits` scope.